`classic.*` events are among those that the sec-default mod, Claude Code's security default for organizations, continues past the user tier. The user tier is the place in the hook chain where the plugins a person installs sit, and continuing past it is the move `next.to(e, "append")`. As a result, the organization's settings hooks see the engine's input, and the answer they give stands.